**`CLAUDE_RUNNER_CHECKOUT_PATH`: what the hook must leave there**

`CLAUDE_RUNNER_CHECKOUT_PATH` is the absolute path at which a `checkout` lifecycle hook has to leave a working tree, checked out at the revision the session requested. The hook is the script that replaces the built-in clone and fetch on a Claude Code self-hosted runner, in self-hosted environments (public beta on Team and Enterprise plans). The tree doesn't have to be on a branch. A detached HEAD is acceptable, since the runner creates the session's working branch on top of it.